Scientists can carry out tasks "at an entirely new scale and efficiency" with AI agents built on Claude, according to the Broad Institute's testimonial on Anthropic's life sciences page. The institute counted those agents among the most exciting upgrades in the next generation of the Terra.bio platform. It said it has been working closely with Manifold on that generation, which is called Terra Powered by Manifold.